**Q: A teammate told me the Feature Dev plugin splits its work among three separate agents. Did she get that right?**

She did. The Feature Dev plugin in the Claude marketplace deploys three specialized agents, called code-explorer, code-architect and code-reviewer. Each corresponds to one of the areas that the plugin's listing highlights: codebase exploration, architecture design and quality review. The code-explorer agent works out the existing patterns in your code, code-architect puts forward several implementation approaches with their trade-offs, and code-reviewer looks for bugs, security issues and convention violations. The plugin deploys them as part of its 7-phase workflow for building features.